Anthropic's competitor-analysis example format is an XML sample that tells Claude how to write up a company. It holds a name, an overview, a SWOT group (strengths, weaknesses, opportunities, threats) and a strategy. Each SWOT tag contains the placeholder "- Bullet points".

```text
<competitor>
  <name>Rival Inc</name>
  <overview>A 50-word summary.</overview>
  <swot>
    <strengths>- Bullet points</strengths>
    <weaknesses>- Bullet points</weaknesses>
    <opportunities>- Bullet points</opportunities>
    <threats>- Bullet points</threats>
  </swot>
  <strategy>A 30-word strategic response.</strategy>
</competitor>
```